**What happens when `cli_path` is not set**

`cli_path` is optional in the Python Claude Agent SDK's `ClaudeAgentOptions`. Left unset, it lets the SDK discover the Claude Code CLI on its own by searching your `PATH` and common install locations for a `claude` executable. If the search comes up empty, connecting fails with a `CLINotFoundError`, and the message contains install instructions for your platform. When Claude Code is simply not installed, installing it resolves the error.